**Q: It seems odd that a company that rebuilt its whole product would advise "build on what already works." How does monday.com square that?**

The lesson is about monday.com's promise to customers, which carried through the rebuild. In Anthropic's August 20, 2026 article, the team explains that monday.com has always described itself as the place where people team up to drive business outcomes. Its agent-first rebuild extends that same promise to a new kind of team member. According to the team, people still come to monday.com to achieve their goals. What has changed is that some of the team members working alongside them are now agents.